A financial analyst with a Claude Enterprise seat is preparing a summary of quarterly results with a chart. His habit is to copy each draft out of the chat into a separate document, edit it there, paste it back for another round, and lose track of which version is current.

Artifacts are the Claude feature for this kind of work. They let users create and iterate on documents, code, analyses and visualizations within conversations. He can have Claude produce the written summary or the chart as an Artifact, then keep asking for changes in the same conversation, such as a shorter opening or a different breakdown of the figures. When the piece is ready for his manager, he can take it out of the conversation, because Artifacts can be exported and shared.